**Q: What kinds of jobs can scripts inside a Claude skill handle?**

Scripts are executable code files that Claude can run as part of a skill, handling complex operations more reliably than instructions alone. Examples fall into four areas:

- Data work: cleaning data, running calculations, and creating charts or dashboards
- Document work: file processing such as batch editing and applying formatting
- Integrations: connecting the skill to other tools you use, such as fetching data from external sources
- Media processing: transforming images, editing videos, and generating audio

When you build the skill through conversation, Claude creates the code for tasks you describe that need it.